The draft skill in the legal-clinic plugin of Anthropic's claude-for-legal repository begins by telling Claude to load the clinic's configuration file:

```
~/.claude/plugins/config/claude-for-legal/legal-clinic/CLAUDE.md
```

From that file Claude is to take the clinic's practice areas, its practice-area templates, its jurisdiction (the state, the local court and any local rules that have been ingested) and its supervision style. The facts of the case come from a separate place, the case notes or the intake summary.